The Office Agents page in the Enterprise Admin Console is where an admin manages Claude for Microsoft 365, the add-in for Excel, PowerPoint, Word, and Outlook. It controls four things: Office apps, features, document access policies, and skills. The add-in draws on other console settings as well, namely the model list, the OpenTelemetry collector, and some of the MCP servers. Both the collector and those servers have to allow CORS for the add-in.